# Code review: a Python worker that serves MCP tools in a self-hosted sandbox

The program under review is a Claude Managed Agents (beta) self-hosted sandbox worker. It serves the tools of an internal MCP server, which were already declared on the agent as custom tools.

```python
import asyncio
import os
from anthropic import AsyncAnthropic
from anthropic.lib.environments import EnvironmentWorker
from anthropic.lib.tools.agent_toolset import beta_agent_toolset_20260401
from anthropic.lib.tools.mcp import async_mcp_tool
from mcp import ClientSession
from mcp.client.streamable_http import streamable_http_client

MCP_SERVER_URL = "http://mcp.internal.example.com:8000/mcp"


async def main() -> None:
    environment_key = os.environ["ANTHROPIC_ENVIRONMENT_KEY"]
    environment_id = os.environ["ANTHROPIC_ENVIRONMENT_ID"]
    async with (
        streamable_http_client(MCP_SERVER_URL) as (read, write, _),
        ClientSession(read, write) as mcp_session,
        AsyncAnthropic(auth_token=environment_key) as client,
    ):
        await mcp_session.initialize()
        listed = await mcp_session.list_tools()
        mcp_tools = [async_mcp_tool(tool, mcp_session) for tool in listed.tools]
        await EnvironmentWorker(
            client,
            environment_id=environment_id,
            environment_key=environment_key,
            workdir="/workspace",
            tools=lambda env: [*beta_agent_toolset_20260401(env), *mcp_tools],
        ).run()


asyncio.run(main())
```

**Session lifetime: approved.** The connection is made once at startup, and `run()` sits inside the `async with` block, so one MCP session stays open for the worker's whole life.

**Tool registration: approved.** `async_mcp_tool()` converts each MCP tool into something the worker can run, and the `tools` factory lists the results beside the built-in toolset from `beta_agent_toolset_20260401()`. A TypeScript port would use `mcpTools()` with `betaAgentToolset20260401()`, and a Go port `mcp.NewBetaTools()` with `agenttoolset.BetaAgentToolset20260401()`. Those are the only other SDKs that ship `EnvironmentWorker`.

**Authentication: approved.** The client uses the environment key as `auth_token`, so no Claude API key is needed on this host.

**Timeout: change requested.** The session has no read timeout. Import `timedelta` from `datetime` and write `ClientSession(read, write, read_timeout_seconds=timedelta(seconds=60))`. A hung MCP call then produces an error result in place of a stalled call.

**Deployment note.** Create `/workspace` before launching the worker, because the directory has to exist at start.